Whole-conversation compaction, which summarizes every message and keeps no turns, is the route to changing `system` or `tools` without losing thinking under Claude API on-demand compaction (beta `compact-2026-09-04`). Normally a change to either field after a compaction can invalidate the thinking in the turns kept behind the `compaction` block; it has no other effect. With no kept turns there is no such thinking to invalidate. Run the compaction under the existing `system` and `tools`, then make the change on the next request.